**Which Greptile plugin capability fits the task?**

The Greptile plugin connects Claude Code to Greptile, an AI code review agent that comments on pull requests (proposed code changes submitted for review). Its capabilities suit different moments in development work.

*You want feedback on code in progress.* Run a Greptile code review on your working branch from Claude Code.

*Greptile has already commented on a pull request.* View its automated review comments in Claude Code and resolve them there. The plugin's marketplace listing says that handling comments this way eliminates context-switching between terminal and browser.

*You need to locate a particular pull request.* Use the pull request management tools, which list pull requests and offer four filters: repository, branch, author and status.

*You need the full review.* The plugin provides access to detailed code reviews.

*You remember a piece of feedback but not where it appeared.* Search across all Greptile-generated feedback.

*You want to know how your organization does something.* Search the organization's knowledge base and coding patterns.

*Your organization wants its own conventions recorded.* Define custom coding standards and patterns through the plugin, which also lets you manage them afterward.

The last two cases both involve coding patterns, from different sides: one looks them up, while the other defines and manages them.